A freelancer named Noor is wrapping up one client's Salesforce work and starting another's. Before deploying anything, she wants to connect to the new org, confirm which org she is on, and drop the old one.

The Salesforce Development plugin for Claude Code has three commands for this. `/login` authenticates to a new Salesforce org via the browser, using `sf org login web`, and can optionally set that org as the project's default target. `/org` shows just the connected org's details: alias, edition, API version, instance URL and username. Noor can read those values to check where she is pointed. `/logout` signs out of one or all Salesforce orgs, using `sf org logout`, and it confirms before the destructive action. Noor runs them in that order:

```
/login
/org
/logout
```